Draft bids sit in the sandbox of a construction-estimating assistant while its agent reads supplier listings returned by an outside catalog tool. The developer wonders whether text planted in a listing could get those drafts sent somewhere else.

It could. In Claude Managed Agents (beta), third-party tool output, fetched web content, repository files and other untrusted input can carry a prompt injection: embedded instructions that steer the agent. Since an allowed host accepts uploads too, such an injection could use it to copy files out.

Two measures reduce the risk. First, set the `bash` tool's permission policy to `always_ask` or `auto`. Second, when the environment specifies no `packages`, leave `allow_package_managers` at `false` and put only the needed hosts in `allowed_hosts`. The Python SDK call below applies the second measure:

```python
environment = client.beta.environments.create(
    name="estimating",
    config={
        "type": "cloud",
        "networking": {
            "type": "limited",
            "allowed_hosts": ["catalog.example.com"],
            "allow_package_managers": False,
        },
    },
)
```